Who can open an artifact depends on where it was published. For a page published by a Claude Tag session, access follows the Slack channel it came from, so people with access to that channel can view it. In the other case, you own the artifact and decide who gets in, using sharing options that vary with your plan and your organization's settings. That second model applies to artifacts from your own Claude Code sessions.